Finding and screening deals, working through a due diligence checklist, drafting a memo for the investment committee, and watching portfolio company KPIs are all tasks that one Claude plugin covers. Within Anthropic's open-source financial services plugins, that plugin is the private equity add-on. Because it uses the shared tools and connectors of the financial analysis core plugin, the core plugin goes in first.